**Architecture decision record: memory for a multi-cloud Claude research agent**

*Context.* Our research agent calls Claude through more than one provider, and we expect to adopt newer models as we go. Its findings must survive from one conversation to the next.

*Decision.* We adopt the memory tool, which lets Claude keep files that persist between sessions. Requests carry this entry in `tools`:

```json
{"type": "memory_20250818", "name": "memory"}
```

*Model coverage.* The tool is stable, Anthropic-provided, and available on all Claude 4 and later models. Supported models include `claude-opus-5-6`, `claude-sonnet-5-6`, `claude-haiku-5-5`, `claude-fable-5-2`, `claude-mythos-5-2`, `claude-haiku-4-5-20251001`, and `claude-opus-4-5-20251101`.

*Platform coverage.* Its status is stable on the Claude API and on six further platforms: Amazon Bedrock, Amazon Bedrock (bedrock-runtime), Claude Platform on AWS, Claude Models on Google Cloud (Anthropic managed), Claude Models on Google Cloud (Google managed), and Microsoft Foundry.

*Storage.* Memory lives entirely in our application, so the location and format are ours to choose. Claude addresses files by paths that begin with `/memories`, a prefix that our handler (the code that runs Claude's memory requests) translates into real storage. A per-user directory and keys in a database are both valid targets. We chose database keys.

*Consequences.*

1. A later conversation continues from earlier memory under two conditions: its request sends the same `tools` entry, and the handler serves the same store. Every service that starts a conversation therefore shares one entry definition and one database.
2. The handler must confine every operation to `/memories` and reject paths outside it. This safeguard is known as path traversal protection, and it is a security requirement of our implementation.